**RTMS for Zoom Webinars**

Zoom Webinars uses `webinar.rtms_started` as its RTMS start event and `webinar.rtms_stopped` as its stop event, and it runs on a General App. The payload ID is the unexpected part: webinar payloads identify the webinar with `meeting_uuid`, not `webinar_uuid`. The RTMS webhooks reference in the partner-built Zoom plugin (anthropics/knowledge-work-plugins) flags this in its product table with the note "(not webinar_uuid!)".